A Bun application that must send its Claude API traffic through a proxy, say one listening at `http://localhost:8888`, can give that URL straight to the Anthropic TypeScript SDK. Each runtime has its own way of expressing a proxy in the client's `fetchOptions` object. For Bun, the URL string goes in the property called `proxy`:

```typescript
const client = new Anthropic({
  fetchOptions: { proxy: "http://localhost:8888" }
});
```